`ExpiresInSeconds` in the Anthropic Go SDK (1.65.0 or later, no beta header) sets when a Claude Files API file expires, but expiry isn't a guaranteed-deletion control. Messages that reference the expired file fail, yet that doesn't amount to a guarantee that the file's data has been deleted. A developer should not assume such a guarantee when deciding how data is handled.